**Do secret names matter when running Claude Code GitHub Actions on a cloud provider?**

*I pasted the Bedrock example workflow but gave my repository secret my own name. Now I get an auth error. Could that be it?*

It could. When an authentication error appears, confirm that each secret name in the workflow file matches a secret you added to the repository. The Amazon Bedrock example reads this one:

```yaml
role-to-assume: ${{ secrets.AWS_ROLE_TO_ASSUME }}
```

The Google Cloud's Agent Platform example references `GCP_WORKLOAD_IDENTITY_PROVIDER` and `GCP_SERVICE_ACCOUNT`, while the Microsoft Foundry example references `AZURE_CLIENT_ID`, `AZURE_TENANT_ID` and `AZURE_SUBSCRIPTION_ID`. A custom GitHub App also needs `APP_ID` and `APP_PRIVATE_KEY`. Should the names already agree, check the `id-token: write` permission and the trust configuration's repository condition.